**How to assemble the final report of a preserved-thinking migration**

Use these steps after auditing a Claude API integration for history edits. On models with preserved thinking (Claude Fable 5.2, Claude Mythos 5.2, Claude Fable 5.1, Claude Mythos 5.1, Opus 5.5+, Sonnet 5.5+ and Claude Haiku 5.5), rewriting an earlier turn invalidates the later `thinking` blocks.

1. **Lay out eight parts in this order:** (1) scope, traffic classes, platform and model, enforcement status and quality bar; (2) baseline; (3) causes found; (4) changes; (5) causes measured and decided; (6) reasoning lost by routing; (7) production setting, CI replay and alert; (8) next step or approvals needed.

2. **Give every cause its own diff.** Number the diffs in the order of application and show the break share (the fraction of conversations with a break) before and after. Tag each one *applied and measured*, *proposed* or *needs an eval*.

3. **Separate the edits that cannot be made append-only.** An append-only form adds to the conversation and changes nothing already sent. Where an edit has no such form, the deliverable is a decision instead of a code change. List it as *measured and decided*, and write down what you measured, what keeping the edit costs, and the setting you chose: `"error"` (the request fails) or `"drop_block"` (reasoning after the edit is lost, and serving continues).

4. **Make the production setting the last diff.** It needs explicit approval and a measured slice with zero new drops for every fixed cause. Never use `"error"` in production while a measured but unfixed cause remains.

5. **Finish with one concrete next step:** a measurement budget, an eval prerequisite, or "no changes recommended".